**Q: Our team has a shared audit service. I thought Claude Code hooks could only run shell commands, so do I need a wrapper script to reach it?**

No wrapper is needed. An HTTP hook (`type: "http"`) makes Claude Code POST the event data to an HTTP endpoint instead of running a shell command. Your service receives the same JSON that a command hook would read on stdin. It returns results in the HTTP response body, using the same JSON output format as command hooks.

HTTP hooks fit any case where a web server, cloud function or external service should handle the hook logic, and a team's shared audit service is one of them.